**Q: What does Claude Code's sec-default mod do with the tool list when the managed config is broken or unreadable?**

It leans toward the organization. sec-default is the built-in mod that keeps an organization's policy out of reach of plugins a person installs, and at `tool.list` it handles two kinds of trouble.

Where the managed MCP server file cannot be read, every `mcp__` tool counts as the organization's, and no addition stands.

In three other situations the listing produced by the organization's tiers stands whole: when there is no policy to read, when any listing is refused, and when a listing contains an entry that has no name.